**Quickest way to test whether one particular `workspace_id` from my analytics rows is the default workspace?**

Pass the ID to Get Workspace and look at the name. If the response contains `"name": "Default"`, the ID belongs to your Claude Console organization's default workspace.

The check is useful because the Usage and Cost Analytics API (beta) doesn't mark default workspace rows with `null`; they hold a real `wrkspc_` ID that looks like any other. It often seems unfamiliar because List Workspaces leaves the default workspace out unless the call includes `include_default=true`, so you may never have seen the ID in a listing.